**Microsoft Foundry, Claude Opus 4.5: model ID with the date or without?**

Without. On Microsoft Foundry the model ID is `claude-opus-4-5`. The same undated string is the model ID on Claude Platform on AWS, and on the Claude API it serves as the alias for Claude Opus 4.5.

The dated form, `claude-opus-4-5-20251101`, belongs to two places: the Claude API and Claude Models on Google Cloud (Anthropic managed). So the Claude API has both strings, one as the ID and one as the alias, while Foundry and Claude Platform on AWS list only the short one. Amazon Bedrock and the Google-managed Google Cloud offering use different formats altogether. Claude Opus 4.5 is deprecated and retires on January 22, 2027.